Optimizing for both deep technical analysis and quick responses, according to the use case, was possible for Grafana Labs because it drew on a family of models. Its Grafana Assistant used Claude Sonnet 3.7 and Claude Haiku 3 as main models. On observability requirements ranging from understanding database queries to producing accurate visualizations, Claude's performance was described as consistently superior. Both claims come from Anthropic's customer case study on Grafana.